**`t_received` and the freshness formula in SEP-2549**

`t_received` is the local time at which a Model Context Protocol (MCP) client received a response. SEP-2549 (created 2026-04-09, Final) combines it with `ttlMs`, the server's time-to-live in milliseconds, to decide freshness. The client SHOULD consider the response fresh while this condition holds:

```
now < t_received + ttlMs
```

After the TTL expires, the response is stale and the client SHOULD re-fetch it on the next access. The SEP records the design as accepted, so later protocol changes are found in the current MCP specification.